Checking a model's evaluations requires a trusted reference to compare them with. One education nonprofit developed such reference sets, called golden datasets, internally and had subject matter experts validate them manually. Model evaluations were then benchmarked against those datasets within an LLM-as-a-judge framework. This was Pratham's approach for its Claude-powered Anytime Testing Machine, according to Pratham AI Lead Sravana Chandra.